**Code review: an admin login script for the `ant` CLI**

A teammate submitted this script. Its aim is to obtain the `org:admin` OAuth scope, used for Claude API organization-administration endpoints, on an existing `ant` profile (a stored login), call `claude-opus-5-6`, and clean up.

```sh
ant profile set scope org:admin --profile default
ant messages create --model claude-opus-5-6 --max-tokens 1024 --message '{role: user, content: "Hello"}'
ant auth logout --all
```

**Line 1 changes nothing yet.** `scope` is a valid config key, but scopes are requested at login and stored on the profile. The new value applies only after a fresh `ant auth login`.

**Line 1 also picks the wrong profile.** A profile's scopes accompany all tokens it issues. Leave `default` unprivileged for inference, put the privileged scope on a separate profile like `admin`, and choose between them with `--profile` or `ANTHROPIC_PROFILE`.

**Line 2 can't work with `org:admin` alone.** That scope by itself cannot call Claude. `ant auth login --scope "org:admin"` has the same limit, because it replaces the normal scopes, whereas `--admin` adds to them.

**Line 3 is too destructive.** `ant auth logout --all` wipes every profile and credential. It is reserved for the case where no other profile can be activated, and it should then be run as `env -u ANTHROPIC_BASE_URL ant auth logout --all`.

A revision for `ant` 1.39.0 or later, assuming `default` is the profile marked `*`:

```sh
ant profile list
ant auth login --profile admin --admin --base-url https://api.anthropic.com
ant profile set base_url https://api.anthropic.com --profile admin
ant profile activate default
ant auth status
```

The final command confirms which scopes the active token now has.